At a travel booking company, five different services call Claude using one key that everyone shares. The engineering manager can't tell the services apart, and she can't give the reporting job narrower permissions than the customer chat service.

Service accounts are the Claude Platform's answer. Anthropic introduced them on June 17, 2026, alongside the general availability of Workload Identity Federation (WIF), the feature that replaces static API keys with short-lived credentials. With service accounts, each workload can have its own identity, roles and audit trail instead of a shared API key. Her reporting job and her chat service could each get a separate service account, linked to its existing external identity by a federation rule, and the access token each one receives is bounded by its own service account's roles.